**The `principal://` member for one Claude Tag agent**

A `principal://` member names a single Claude Tag agent, which is Claude's identity in one Slack channel, in a Google Cloud IAM grant. In a Google Cloud identity connection without a service account, roles are granted on each resource directly to the federated identity, and this member limits a grant to one agent. It ends with the agent's full subject, written unescaped. In this example the project number is `123456789` and the workload identity pool ID is `claude`:

```text
principal://iam.googleapis.com/projects/123456789/locations/global/workloadIdentityPools/claude/subject/wimse://identity.anthropic.com/org/<your organization ID>/agent/<agent ID>
```